Thirty days is the limit within which Anthropic deletes its copies of a district's data after that district leaves Claude, unless retention is legally required. The departing district can also ask to have its data returned. Individual educators don't have to wait for such an event, because they can remove their chats from the dashboard whenever they like. Both forms of deletion are part of Claude for Teachers, Anthropic's offering for US K-12 educators.